**From customer abilities to a classification**

Start with what a customer of your product can actually do with Claude. If that person can phrase instructions freely and can also obtain whatever output they request, the offering falls in Claude Platform's promptable class. If either ability is missing, or both are, it falls in the non-promptable class, provided that the product itself enforces the restriction. An unenforced limit doesn't change the answer to either question.